# Troubleshooting: an error from `GET /v1/organizations/tunnels/{tunnel_id}`

**Symptom.** An existing integration calls Get Tunnel, the deprecated Admin API endpoint from Anthropic that retrieves one MCP tunnel by ID, and receives an error response in place of the tunnel.

**Read the error code.** Look in the response body for `error.details.error_code`. The code listed for this endpoint is `sandbox_egress_restricted`, which comes with HTTP status 403. Get Tunnel can also return the general HTTP errors shared by every Claude API method, so inspect the body as well as the status before deciding which error occurred.

**Compare the request with a reference call.** The request below has the expected shape, with the tunnel ID in the path and three headers:

```bash
curl https://api.anthropic.com/v1/organizations/tunnels/$TUNNEL_ID \
    -H 'anthropic-version: 2026-10-21' \
    -H 'anthropic-beta: mcp-tunnels-2026-05-19' \
    -H "Authorization: Bearer $ANTHROPIC_API_KEY"
```

**Check the beta header and the scope.** The combination under which existing integrations continue to work is the `mcp-tunnels-2026-05-19` value in `anthropic-beta` together with the `org:manage_tunnels` scope. The values `mcp-tunnels-2026-06-22` and `workspace:manage_tunnels` belong to the replacement, `/v1/tunnels` on the Claude API.

**Consider whether the endpoint is still there.** Support for the older header and scope holds during the migration window only. After the window, the Admin API endpoint will be removed, and the integration has to use `/v1/tunnels`.